**What does streaming text to stdout look like in the TypeScript Agent SDK?**

*I'm comfortable with async iterators and just need the right field names.*

Pass `includePartialMessages: true` inside `options`, iterate over `query` from `@anthropic-ai/claude-agent-sdk`, and narrow the types:

```typescript
import { query } from "@anthropic-ai/claude-agent-sdk";

for await (const message of query({
  prompt: "List the files in my project",
  options: {
    includePartialMessages: true,
    allowedTools: ["Bash", "Read"]
  }
})) {
  if (message.type === "stream_event") {
    const event = message.event;
    if (event.type === "content_block_delta") {
      if (event.delta.type === "text_delta") {
        process.stdout.write(event.delta.text);
      }
    }
  }
}
```

In the TypeScript Claude Agent SDK, a streaming message is recognized by `message.type === "stream_event"`, and the raw API event sits in `message.event`. Text arrives on `content_block_delta` events whose `event.delta.type` is `text_delta`, and each chunk is in `event.delta.text`.